One encryption key is not enough for a self-hosted Claude Managed Agents server that starts on a backup older than your last key rotation. In that case the server must be given two values, in its Secret or its `.env` file. The key that was in use on the server when the backup was taken belongs in `CMA_STORE__CREDENTIALS_ENCRYPTION_KEYS_RETIRING`. The most recent key belongs in `CMA_STORE__CREDENTIALS_ENCRYPTION_KEY`. This two-key requirement is tied to rotation, so check whether the key changed between the backup and the restore.